A developer maintaining a recipe-suggestion app in Ruby has scattered `puts` lines around every Claude API call to see what the app is doing. She wants structured records of those calls instead of hand-written log lines.

OpenTelemetry tracing in the Anthropic Ruby SDK fits this goal. The SDK records calls as spans, the units of work that make up a trace. Two libraries have to be loaded: the Anthropic SDK and the OpenTelemetry SDK.

```ruby
require "anthropic"
require "opentelemetry/sdk"
```

She also needs a tracer provider, the OpenTelemetry object that handles spans, and the order matters. The tracer provider must be registered before the first call that should be traced. In her app, the `OpenTelemetry::SDK.configure` block that registers it therefore belongs in startup code, ahead of the first `client.messages.create` call she wants to observe.